**Q: Is the option to download Message Batch results in the Claude Console always on, or can it be switched off?**

It can be switched off, and at two levels. Downloading batch results in the Console can be disabled for the entire organization, or on a per-workspace basis so that only selected workspaces lose the option.

This control adds to the isolation the Message Batches API already provides. A batch and its results stay within the Workspace that created them, where API requests in that Workspace, or users with permission to view Workspace batches in the Console, can access them. Results are available for 29 days after the batch is created.